The `/write-query` skill in Anthropic's Data Analyst plugin ends its workflow with a step titled "Offer to Execute". If a data warehouse is connected, the skill tells Claude to offer to run the SQL query it has written and analyze the results. If the user wants to run the query themselves, it is ready to copy-paste.